**"Just use the other login," says a coworker**

Tariq needs to connect an Azure subscription for a courier-dispatch tool, but his page offers nothing to click. A coworker points out that the control shows up under the company's other organization and suggests doing it from there, then shifting it over later.

The later shift is the flaw. In Claude Platform's Verification Portal, a user who sees "You have view-only access here" has no **Link account** button. Switching to another organization to get the button is a mistake, because Tariq can't move the link afterward, and a cloud account can be linked in only one place at a time.

He should ask an admin of all the organizations that are linked to his in the portal to link the account, or contact Anthropic support.